**Rewriting our Java agent in Rust: does the loop helper carry over?**

*Our Java service lets the Claude SDK run the tool loop for us. We're moving it to Rust and I figured every SDK had the same helper.*

Not that one. The helper you use in Java is the tool runner, a beta feature offered in the C#, Go, Java, PHP, Python, Ruby and TypeScript SDKs. In Rust, a Claude agent with custom tools is built with the manual agentic loop.

Budget for writing the steps the runner handled for you: call the API, detect tool use requests in the response, execute the matching functions, send the results back to Claude, and repeat until Claude stops calling tools.